`folder-files` is the skill in the Claude Marketplace's Folder plugin that covers finding, reading, saving and editing files in Folder. It also handles bringing in a file from a link or from the computer, seeing a file's history, and putting a version back. The listing says to use it when the person asks about one of their files or asks to save one.